# Briefing: Four Fragile Points in the copilot-kit-ag-ui Quickstart

The copilot-kit-ag-ui quickstart (anthropics/claude-quickstarts) joins a Claude Managed Agent to CopilotKit through the `@ag-ui/claude-managed-agents` adapter, which translates between Managed Agents and the AG-UI protocol. Its design notes record four places where the integration can break or falls short of production use.

**Duplicate `rxjs` copies.** RxJS observables pass between the AG-UI client and the CopilotKit runtime. If the dependency tree holds two copies of the library, `instanceof` checks can break. An `overrides` entry in `package.json` pins one version, so the workspace shares a single copy.

**Shifting tool arguments.** The notes list three version-dependent shapes in which CopilotKit's runtime delivers tool args: a typed object, an object with every number stringified, and an object whose nested arrays arrive as JSON strings. Blind-spreading `props.parameters` into a component breaks silently when the wire format shifts. For that reason, `web/src/viz/renderers.tsx` normalizes the structure and runs the args through coercing zod schemas before it mounts anything.

**Custom tools called from a repl.** When a custom tool call is wrapped in a repl script, the session parks on the repl call itself. Version 0.0.1 of the adapter treats that state as unanswerable and interrupts. The system prompt of the `financial-assistant` agent therefore tells it to call the visual tools, which render the charts, directly and never from inside repl scripts. The line can be dropped once the adapter handles repl suspension.

**In-memory sessions.** The store that maps threads to sessions is the adapter's bounded in-memory default. `index.ts` wraps it only to log each new session's Console trace URL. Restarting the server starts fresh sessions, and the old ones are not deleted. The notes call this fine for a demo and not for production, where the adapter accepts a persistent `sessionStore`.